**`user.message` in Claude Managed Agents**

The `user.message` event delivers a user's message to a Claude Managed Agents session (beta header `anthropic-beta: managed-agents-2026-04-01`). Its `content` field is an array of content blocks, such as a block with `type` set to `text` and the wording in `text`. A raw HTTP client places the event in the `events` array and POSTs it to `/v1/sessions/$SESSION_ID/events`.

```bash
curl -X POST https://api.anthropic.com/v1/sessions/$SESSION_ID/events \
  -H "Content-Type: application/json" \
  -H "x-api-key: $ANTHROPIC_API_KEY" \
  -H "anthropic-version: 2026-10-21" \
  -H "anthropic-beta: managed-agents-2026-04-01" \
  -d '{
    "events": [
      {
        "type": "user.message",
        "content": [{ "type": "text", "text": "Review the auth module for security issues" }]
      }
    ]
  }'
```